**What a module reload does to a mod's background timers**

Reloading a Claude Code mod's module ends the timed background work that the mod had running. A once-a-minute check or a delayed one-time callback started before the reload doesn't continue after it. This applies to timers created through the clock namespace of the mods API, the `$` object each hook receives: repeating timers from `$.clock.every` and one-time timers from `$.clock.after`. Each of those calls also returns a timer with a `cancel()` method.